**Decision guide: does the Caffeine connector fit the job?**

Caffeine appears in the Claude marketplace (claude.com/marketplace/plugins/caffeine) as a connector, under the tagline "Describe an app and Caffeine builds, deploys, and hosts it — no servers, no setup." The questions below help in weighing it.

**Is the goal a web app?** Caffeine is an AI app builder for creating apps on demand. From a plain-language description, Claude and Caffeine build and ship a complete full-stack web app.

**Is avoiding setup a priority?** The finished app is hosted in one place, and the user sets up neither servers nor databases.

**Does it matter whether the app can be shut off?** Caffeine's listing draws a contrast with a normal cloud account here. It claims that Caffeine apps can't be taken down or shut off, and that they are built to be immune to infrastructure hacks and traditional cyber attacks. These are Caffeine's statements about its own product.

**Is an account acceptable?** Using the connector requires a caffeine.ai account. Apart from its project and chat tools, the connector includes three others: `caffeine_auth_status`, `caffeine_credit_usage` and `caffeine_local_setup`.

**How much confirmation is wanted?** The connector lets read-only actions run seamlessly. An action that would create, change or delete a project is different, because it always asks first.